**Q: New to this. What do I install and import before trying the Claude Cookbook example that pulls JSON out with tool use?**

The April 2024 recipe "Extracting structured JSON using Claude and tool use" is in Python and installs three packages:

```
%pip install anthropic requests beautifulsoup4
```

It then imports what it needs, creates the Claude API client and picks a model:

```python
import json
import requests
from anthropic import Anthropic
from bs4 import BeautifulSoup

client = Anthropic()
MODEL_NAME = "claude-haiku-5-5"
```

The `anthropic` package supplies the `Anthropic` client that sends requests. `requests` and `BeautifulSoup` fetch and parse a web article for the summarization example, and `json` pretty-prints results. Watch the naming difference: the package you install is `beautifulsoup4`, but you import `BeautifulSoup` from `bs4`.